**Zero data retention and agent session storage**

An organization that already has zero data retention (ZDR) in place with Anthropic gets the same treatment for its self-hosted agents' requests to Claude as for any other Messages API call. The history of each agent session, meanwhile, is kept in a database belonging to the organization. Anthropic set out both points in November 2026 for the private beta of self-hosted Claude Managed Agents.